Under-reporting a role's effective access is the documented risk of listing per-feature grants, such as `chat`, while ignoring what a single broad permission covers. The Anthropic Terraform provider (public beta) advises anyone enumerating those grants from `anthropic_beta_rbac_role_permissions` to count each product-feature entitlement that such a permission covers as granted. The permissions in question are the blanket rows, whose `action` is either `capability_access_all_ga` or `capability_access_all`.